**Q: Can an OpenShell network rule be limited to one HTTP method on one path, rather than opening the whole host?**

Yes, with a REST-inspected rule. In NVIDIA OpenShell's policy advisor guide (v0.1.2), each endpoint in such a rule gives `host`, `port`, `protocol: "rest"`, `enforcement: "enforce"` and a `rules` list. The list holds `allow` entries, each with a `method` and a `path`. The guide's example lets the binary `/usr/bin/gh` send PUT requests to `api.github.com:443`, and only on `/repos/NVIDIA/OpenShell/contents/**`. The endpoint from that example is shown below, and `/usr/bin/gh` is named separately in the rule's `binaries` list.

```json
{
  "host": "api.github.com",
  "port": 443,
  "protocol": "rest",
  "enforcement": "enforce",
  "rules": [
    {
      "allow": {
        "method": "PUT",
        "path": "/repos/NVIDIA/OpenShell/contents/**"
      }
    }
  ]
}
```